Before writing a nightly job that records which Plugins exist in his company's Claude Enterprise organization, Dmitri has to tell an administrator what kind of key to issue him.

The job will call List Plugins, `GET /v1/organizations/plugins`, in the Claude API's Plugins API. The endpoint accepts these credentials:

- an Admin API key with the `read:plugins` scope
- an Admin API key with the `read:org_audit` scope
- a Compliance Access Key with the `read:compliance_org_data` scope

The last option has a condition: `read:compliance_org_data` is accepted only while the Compliance API is enabled. If the Compliance API is not enabled for his company, Dmitri should ask for an Admin API key with one of the first two scopes. No key helps a Claude Platform (Claude Console) organization or one with HIPAA readiness enabled, since the Plugins API is not available to them.